`anthropic-version` and `anthropic-beta` keep the same values in all three of Anthropic's curl examples for List Sessions, the beta Claude API endpoint (`GET /v1/sessions`) that lists Managed Agents sessions. The requests for Claude Platform on AWS and for Google Cloud (Anthropic managed) send them exactly as the request to `api.anthropic.com` does:

```bash
-H 'anthropic-version: 2026-10-21' \
-H 'anthropic-beta: managed-agents-2026-04-01'
```